**Setting the local port and default language for the Zoom scribe skill**

A developer who wants to choose the port of the local server, or a default language code such as `en-US`, can do so through two optional environment variables. They are documented for the scribe skill of the Zoom plugin, a partner-built plugin in the anthropics/knowledge-work-plugins repository, and the skill's reference marks both as not required. The server port is set with `PORT`, and the language code is set with `LANGUAGE`.